Where does a Claude Managed Agents session (beta) learn which subagents are on the team? It reads them from the configuration of the coordinator, the agent that hands out the work, where they were saved under the `multiagent` field through `agents.create()` or `agents.update()`. Client code that starts sessions therefore does not list the reviewer, the test writer or any other member. It passes only the coordinator's ID as `agent` to `sessions.create()`, which has no need of a roster parameter. A session budget is the addition to make when dynamic workflows are on.